**Claude acts like it never had our ticketing tools**

*New to this. Our agent on self-hosted Claude Managed Agents uses an MCP server for tickets, and today those tools aren't there. What order do I try things in?*

Absent MCP tools mean that the session couldn't reach that MCP server and carried on without them. Work through the recovery in this sequence:

1. Correct the connection or authentication failure.
2. Send the session a message. Your server retries most failed connections on each turn.
3. Start a new session if the tools still haven't returned, because some failures are never retried.

If the failure was a `401` error, the new session needs a vault that holds the MCP server's credential.